**Auto mode means Claude Code just acts. So QuickDesign's spending checks are switched off there?**

No. The QuickDesign skill, published in the anthropics/claude-plugins-community repository, addresses this directly. It quotes auto mode's guidance as "minimize interruptions, prefer action over planning" and says that the mode optimizes for low-cost, reversible work such as file edits, research and planning. Generating images and videos with QuickDesign costs credits, and the skill states that auto mode does not bypass its paid-generation gates, the pause points that protect that spending. In its words, "The skill takes precedence on cost-bearing actions." What changes in auto mode is the form of the plan-summary gate: the plan still appears, but Claude doesn't wait for a reply.